**Deciding on a threading fallback before the first turn**

Whether a conversation carries on without its message thread (beta server-side storage on the Messages API) after a `thread_unsupported_request` refusal is settled when the SDK thread helper is created. The choice goes among the creation arguments, next to `model` and `max_tokens`. TypeScript code writes it in camelCase as `unsupportedRequestBehavior: "continue_unthreaded"`. Python code, with `anthropic` 2.2.0 or later, passes the snake_case keyword shown here:

```python
thread = client.beta.messages.thread(
    model="claude-opus-5-6",
    max_tokens=16000,
    unsupported_request_behavior="continue_unthreaded",
)
```